**Troubleshooting: a Managed Agents workflow run ended with `program_error`**

*Applies to:* dynamic workflows in Claude Managed Agents (beta, header `managed-agents-2026-04-01`), where an agent starts a workflow run and the server creates session threads for it as the workflow needs them.

*Symptom:* `workflow_run.status_ended` arrives with `result.type` `"error"` and `result.error.type` `"program_error"`.

*Possible causes.* The value says that the workflow failed, which covers three cases: its code failed, it let a failure on one of its threads (or in creating one) end the run, or it broke a workflow rule that is not a limit. The value alone therefore can't separate a bug in the workflow from a failed dependency.

*What it rules out.* An expired run lifetime is reported as `timeout_error`, and too many threads as `thread_limit_error`. The server uses `unknown_error` when it couldn't continue the run, when one of its further workflow limits was exceeded, or when the session terminated on an unrecoverable error. Any error type that your client doesn't recognize should be handled as a generic failure, since new ones can appear.

*Checking for a dependency failure.*

1. Collect the run's threads. Each one, and the `session.thread_created` event that announces it, carries the run's `workflow_run_id`. On all other threads that field is `null`.
2. Read each thread's events. A run's threads can be listed, read and streamed like any child thread.
3. Look for `session.error`. A failure of the model, an MCP server or credentials appears there, on the failing thread's stream. It doesn't end a run by itself, but when it makes a thread fail and the workflow lets that end the run, the outcome is `program_error`.

*What you can't do.* A run's thread accepts no input from the client and can't be interrupted by its ID. To halt the threads of a run that is still open, ask the agent to stop the run.